A person can end up seeing vulnerability findings for GitHub repositories they have no access to by inheriting a Claude Security project (beta, Enterprise plans). This happens after the project's owner is removed from the organization. First in line is a member with the project's Full role; lacking one, the Primary Owner or an Owner of the organization receives it, and private projects are not exempt. The handover waits when the project is paused, until scanning resumes or a holder of the "Manage all projects" permission transfers it.